**`upstream.tls.include_system_cas`**

`upstream.tls.include_system_cas` tells the MCP tunnel proxy (Claude Platform, research preview) to also trust the system CA bundle for upstream TLS. Its default is `false`. The companion field `upstream.tls.ca_file`, a CA bundle for validating upstream TLS, is unset by default. Those two defaults leave the proxy without a trust anchor for an upstream certificate, so any configuration with an `https://` route must set at least one of the fields.